# Worked example: ultracode workflows, their cache, and their effort level

Dana runs Claude Code v2.1.284, has dynamic workflows enabled, and uses a model that supports `xhigh` effort. Those last two conditions are what Claude needs in order to plan workflows under ultracode. She writes this to `~/.claude/settings.json`:

```json
{
  "ultracode": true,
  "subagentPromptCacheTtl": "1h"
}
```

**What happens at session start?** Ultracode is off when its key is unset. Dana's `true` turns it on, so Claude plans a workflow for each substantive task rather than waiting to be asked.

**At what effort?** On her version the `ultracode` key does not alter effort. The level is taken from `effortLevel`, `modelSettings`, and the other effort sources. If a cap such as `maxEffortLevel` applies, the level drops and ultracode keeps running. A colleague on a version before v2.1.284 would see different results from the same file: the session would run at `xhigh`, and a cap below `xhigh` would keep ultracode off.

**How long are workflow requests cached?** Workflows fall outside the main conversation, along with subagents and background or helper requests such as compaction and session titles. Their prompt cache lifetime is set by `subagentPromptCacheTtl` (v2.1.242 or later, any settings file, `"5m"` or `"1h"`), so Dana gets an hour, with cache writes billed at a higher rate than at five minutes.

**What could override that?** `FORCE_PROMPT_CACHING_5M` wins over everything, and `CLAUDE_CODE_SUBAGENT_PROMPT_CACHE_TTL` ranks second. Her key is third. `ENABLE_PROMPT_CACHING_1H`, which requests an hour on every request, ranks below it.